Some end customers of Claude-based products take an action and get a result without describing a request. A buyer makes a purchase and gets "Approved" or "declined". An employee submits a transaction and gets a category from the developer's list. A visitor browses a catalog and reads descriptions written from the developer's product data. Claude Platform, which classifies offerings as promptable or non-promptable, names these typical products a fraud check, expense categorization, and product descriptions, and counts all three as non-promptable.